**`order` on Get Plugin Usage**

`order` sets the sort direction, `asc` or `desc`, on the Claude API endpoint `GET /v1/organizations/analytics/plugins`. It applies to `order_by`, or to the default sort field `plugin_name` when `order_by` is omitted. The default is `asc` for the endpoint's sort column and `desc` when `order_by` names a metric, which yields a top-N ranking. Sending `order` without `order_by` returns 400 if the request also has `group_by[]` or a filter on `product`, `rbac_group_id` or `user_id`.

```
GET /v1/organizations/analytics/plugins?date=2026-03-02&order_by=install_count&order=asc
```